The "Common Room Signal Types — Interpretation Guide", part of the Common Room plugin's account-research skill, gives very high priority to one 3rd-party intent signal: a competitive product being removed from an account's stack, which it calls a window of opportunity. In the same category, a tech stack change suggests that the account may need new integrations, and a spike in website activity indicates an active research phase.